To show a user's video in a window without converting YUV frames, a developer on the Zoom Video SDK for Windows can leave the rendering to the SDK. Two calls do it: `GetVideoCanvas()` on the user, then `subscribeWithView` with the window handle.

```cpp
// SDK renders directly to your window - no YUV conversion needed
IZoomVideoSDKCanvas* canvas = user->GetVideoCanvas();
canvas->subscribeWithView(hwnd, ZoomVideoSDKVideoAspect_PanAndScan, ZoomVideoSDKResolution_Auto);
```

This example, from the partner-built Zoom plugin in anthropics/knowledge-work-plugins, uses the PanAndScan aspect and automatic resolution. The plugin's reference calls the approach the Canvas API.